**Why did Web Fetch stop working after we blocked api.anthropic.com?**

*I'm puzzled. Our developers use Code sessions in Claude Desktop on our own cloud provider, and since we blocked api.anthropic.com in a test group, every web fetch gets refused. I thought nothing depended on that host anymore.*

One check still does. In Code sessions in Claude Desktop on 3P (Claude Desktop on a third-party provider), Web Fetch checks each domain with api.anthropic.com, and it refuses the fetch when it can't make that check.

Set `skipWebFetchPreflight` to `true`, and for the rest of your devices do so before you block the host. Blocking api.anthropic.com is only an option with MDM or a bootstrap server. If you use the Enterprise Admin Console, leave that host unblocked and limit it with Tenant Restrictions.